To keep a small database small, a wedding-planning company's developer stores only one event type about employees' tool requests in Claude Enterprise: the one with "resolved" in its name. Tools that the owner approved by hand are missing from the history.

The Compliance API's Activity Feed spreads connector requests over three activities, and the filter should keep all of them:

- `admin_request_created`: a member asks for a connector in claude.ai, with `request_type` `enable_connector`.
- `admin_connector_request_resolved`: a key approves a request, or a key or an owner denies one.
- `mcp_server_created`: a key's approval adds the connector, or an owner adds it in claude.ai.

An owner approves a request by adding the connector, which normally records only `mcp_server_created`. That is why the single-event filter saw the owner's denials and missed the approvals. The key that reads the feed needs `read:compliance_activities` or `read:org_audit`.